# Inline visuals in the Claude apps

Some explanations are quicker to grasp as a drawing than as a paragraph. In a chat, Claude can build a custom visual as part of its response when a visual is the clearer answer to the question. This is an inline visual. It might be a diagram the reader clicks into while Claude explains, a chart the reader filters while asking follow-up questions, or something that plays when the concept is a sound. The visual streams in alongside the text, and the conversation carries on once it has arrived.

**Placement.** An inline visual belongs to Claude's answer and sits in the flow of the conversation. It does not open in a side panel. People who have used Artifacts can think of it as the lighter version of that feature.

**Kind of output.** Inline visuals are diagrams, charts and tools. The feature is not image generation. The visuals are often interactive, and they can include sliders, draggable points, buttons and even sound.

**How one starts.** Nothing has to be set up, because Claude decides when a visual would help. A user who wants one can also ask for it directly. Any version of "draw this," "show me," "can I see that," or "visualize this" works, and the same phrases bring in a visual when the user expected one and received only text.

**Availability.** While the feature is in beta, it is available on all plans. It works on claude.ai on the web and in the Claude desktop apps, and it does not work on mobile yet.